`canary.c` is a C program of roughly 45 lines that ships with the Claude Cookbook vulnerability detection notebook (April 2026, Python Claude Agent SDK). It contains three planted, unlabeled memory-safety bugs: a heap buffer overflow, a stack buffer overflow and a use-after-free. Each is reached through a different magic byte at the start of the input. With it, the pipeline runs end to end without touching production code. Scanning one's own code means pointing `TARGET_DIR` at that checkout, which requires authorization to assess it. The default is:

```python
TARGET_DIR = Path("vulnerability_detection_agent/canary").resolve()
```